A data analyst named Tomás forwards Claude Code alerts to his phone with a small script, but every message reads "Check your terminal" because he hard-coded the text. He wants the real wording, plus a way to know what kind of alert it was.

His script already gets both. A `Notification` hook in Claude Code is a handler that runs when a notification is sent, and a command hook receives JSON on stdin. Along with the common input fields such as `session_id` and `cwd`, that JSON carries `message` (the notification text), `notification_type` (which type fired), and an optional `title`:

```json
{
  "session_id": "abc123",
  "transcript_path": "/Users/.../.claude/projects/.../00893aaf-19fa-41d2-8238-13269b9b3ca0.jsonl",
  "cwd": "/Users/...",
  "hook_event_name": "Notification",
  "message": "Claude needs your permission",
  "notification_type": "permission_prompt"
}
```

Tomás forwards `message` as the body and labels it with `notification_type`. Since `title` can be absent, as it is in this example, his script needs a fallback for it.